Staff at a publishing house report that Claude looks different this week, and Bertrand, who writes the internal training guides, wants to know whether an organization setting changed. He asks the administrator, Yuki, to check.

Yuki queries the Claude API's compliance activity feed, `GET /v1/compliance/activities`, for two activity types. `org_chat_cowork_unified_enabled` records that the organization's setting for the unified Chat and Cowork experience was turned on, and `org_chat_cowork_unified_disabled` records that it was turned off. Both names can go in the `activity_types[]` filter, which accepts an array.

Each activity has two booleans: `previous_value` gives the setting's value immediately before the change, and `current_value` gives its value immediately after. Both are optional and can be null. When they are missing, the activity's `type` still shows whether the setting was turned on or off.